**Q: I thought requests in the Claude Platform's beta Bedrock API never block on the sandbox starting. That holds for every session, doesn't it?**

It does not. The no-wait behavior applies to sessions that have an `s3_mount` or `s3_object` resource. In a session with no S3 resource and no S3 skills folder, two requests can wait for the session's sandbox and fail if it does not start: Create Session when it includes `initial_events`, and Send Events.

```
POST /anthropic/v1/sessions
POST /anthropic/v1/sessions/{session_id}/events
```

Client code for such a session should be ready for either call to wait and then fail because the sandbox did not start.